The manager of a car wash chain wants a C# desktop utility with one question box and one answer: will the weather bring customers, and how many washes did two sites do together? Intermediate steps would only clutter the window.

Claude's C# SDK includes a tool runner (beta) that executes tool calls and returns the results to Claude. It takes the request as a `MessageCreateParams` and the tools as a second argument. Awaiting `RunUntilDoneAsync()` gives the final message. `getWeatherTool` and `calculateSumTool` are tools the utility defines.

```csharp
var client = new AnthropicClient();
var runner = client.Beta.Messages.ToolRunner(
    new MessageCreateParams
    {
        Model = Model.ClaudeOpus5_6,
        MaxTokens = 1024,
        Messages = [new BetaUserMessageParam { Content = "Weather in Leeds? Also, what's 62 + 49?" }],
    },
    [getWeatherTool, calculateSumTool]
);

var finalMessage = await runner.RunUntilDoneAsync();
foreach (var block in finalMessage.Content)
{
    if (block.TryPickText(out var textBlock))
    {
        Console.WriteLine(textBlock.Text);
    }
}
```

`TryPickText` succeeds for text blocks, and only those are printed.